Every Monday, Wen opens a terminal and logs in to AWS before launching Claude, because she assumes the app would fail on an expired login. Her company runs Claude Desktop on 3P with Amazon Bedrock and a named AWS profile called `claude-desktop`, so the habit is optional.

When the cached IAM Identity Center token is missing or expired, the app prompts her to sign in and runs the command itself:

```bash
aws sso login --profile claude-desktop
```

This opens the browser for IAM Identity Center sign-in and caches a token under `~/.aws/sso/cache/`. If the token can be refreshed silently, the app does that without showing a prompt. Wen's terminal routine still works too: the app and the AWS CLI share the same token cache, so a login from the terminal also serves the app.